Saving a Claude Managed Agents agent with a pinned geography returns a 400 when the workspace does not permit that geography. For instance, pinning to `"global"` fails in a workspace whose allowed list contains only `us`. The check compares the agent's `model.inference_geo` with `allowed_inference_geos` in the workspace's `data_residency` block on the Admin API, and membership is not required when that field is `"unrestricted"`. The feature is in beta under `managed-agents-2026-04-01`.